To give Claude control of a browser your application runs, a Claude API request needs only one addition to its `tools` list. There is no `name` to choose, unlike a user-defined tool, and no beta header to send. A single entry covers the toolset, so actions such as `navigate` and `screenshot` aren't declared separately. That entry is the browser use tool's type:

```json
{
  "type": "browser_toolset_20260801"
}
```